**Q: A new teammate wrote a script that creates groups in our Claude Enterprise org, and it sends no `anthropic-beta` header. Mine always did. Whose is wrong?**

Neither script is wrong. Group and custom-role requests stopped requiring `anthropic-beta: ce-user-management-2026-07-13` on August 19, 2026, so your teammate's version is valid without it. Requests that still sent the header were accepted unchanged, so yours stayed valid too. The requirement went away because the Admin API user-management endpoints for Claude Enterprise (claude.ai) organizations left beta that day. That covered four areas: members, invites, groups, and custom roles. You can remove the header from your script whenever it is convenient.